The floor plan at a contract machining shop is a few years old, and the continuous-improvement coordinator suspects it shows equipment the records lack and omits equipment the records include. After its per-zone tables, the Claude for Manufacturing floor-view setup (in the daily-production-report skill) covers the whole drawing with three items. It lists drawing labels with no plausible asset, as in *"Bandsaw: no asset by that name in the data"*. It lists assets in the data that no label matched, as in *"HAAS-UMC-01 has no machine on the drawing"*. It also raises the unlabeled shapes and asks whether any is a machine. The two mismatch lists are never left empty by omission: if both are empty, Claude says so.